An account-facing support engineer forwards a long ticket thread to the product team with the note "please take a look." The reply comes back a day later: "What do you want us to do with this?"

The note left out the request. In Anthropic's customer-support plugin, the customer-escalation skill lists among its best practices being clear about what you need, and it explains that "investigate" vs. "fix" vs. "decide" are different asks. A receiving team that gets none of these words has to guess which kind of work is expected.

The engineer's remedy is to pick the ask that fits and state it in the escalation. If the cause is still unknown, she asks the team to investigate. If a bug is confirmed, she asks for a fix. If the matter is a design choice, she asks them to decide.